**Asking for Slack actions in plain language**

Turning meeting notes into a canvas document, or telling #general that a deployment is complete, takes only an ordinary sentence typed to the assistant after Slack has been configured. The same holds for identifying a person by email address, pulling up the conversation thread behind a message, and searching the last week's messages about a product launch. All five of these uses appear as examples in the README of the Slack plugin for Claude Code and Cursor IDE.